**What's the fallback when a self-hosted Claude Managed Agents server simply can't fetch the provider's list of models? And is there a gotcha?**

The fallback is a model entry, which you add to the server's settings so that it can use the model without the list. This applies to the two providers that rely on the list to find a model newer than the server's release: `anthropic`, where a gateway in `ANTHROPIC_BASE_URL` might not serve the list, and `bedrock`, where list permissions and `inference.list_models` are the things to check.

The gotcha is effort. Set `effort_default` in the entry, because without it the model can inherit the default effort level of an earlier model. Restart the servers after adding the entry.